**Q: We're about to add Claude to our project channel with Claude Tag. Does it only read the chat messages, or can it look at other material too?**

It can look well beyond the messages. Claude Tag can sift through everything you give it access to, which includes chat history, shared documents, and even your team's connectors and tools. The limit is the access you grant: Claude Tag was designed so that an organization has full control over how much it can reach of sensitive data and tools. Within that access, Claude can answer questions and compile information from multiple sources. The feature works in a team workspace like Slack and is available for Team and Enterprise accounts.